# A finance analyst and an engineer read an attribution report

The two are reviewing output from the beta Usage and Cost Analytics API (`anthropic-beta: analytics-usage-cost-2026-08-24`) for their Claude Console organization, grouped by `actor` and `api_key_id`.

**Analyst:** What does `actor` tell me?

**Engineer:** Who the request is attributed to. It's an object, and its `type` names the kind: user, service account, federated cloud identity, or API key. The federated kind is an AWS or Google Cloud principal, for organizations that access Claude through their cloud platform. The key is the fallback when none of the others is behind the request, and `actor: null` means nothing could be attributed.

**Analyst:** I can't find this `svac_...` account among ours.

**Engineer:** Anthropic manages that one. Token usage from some Claude Managed Agents sessions lands on it with `api_key_id` set to `null`, and it isn't listed with service accounts we create.

**Analyst:** I filtered `actor_ids[]` by Dana's personal key and got nothing.

**Engineer:** A personal key acts as its user, so Dana is the actor and the key appears in `api_key_id`. Service account keys behave likewise for their service account. `actor_ids[]=apikey_...` finds only requests attributed to the key itself, which is the case for legacy workspace keys because they have no linked identity. `api_key_ids[]=apikey_...` returns all the key authenticated, whoever got the attribution.

**Analyst:** Dana also has Claude Code rows, some without a key.

**Engineer:** She signs in with her Claude Console account, so she's the actor either way. When Claude Code creates a key at sign-in, its ID is shown and the key sits in the Claude Code workspace. A sign-in without a key gives `null`.